Marco, who builds a podcast transcription service, obtains an admin token to add a contractor to a project. He exports it and runs his script, but the call seems to ignore the token. His shell profile still exports the everyday key he uses for development.

The cause is credential precedence on Claude Platform. When both `ANTHROPIC_API_KEY` and `ANTHROPIC_AUTH_TOKEN` are set, the Anthropic SDK and the `ant` CLI send the API key. To authenticate Admin API calls with an access token that has the `org:admin` scope, Marco clears the key first and then supplies the token:

```bash
unset ANTHROPIC_API_KEY
export ANTHROPIC_AUTH_TOKEN="<org:admin access token>"
```

In the Python SDK, `client = anthropic.Anthropic()` then reads the token from `ANTHROPIC_AUTH_TOKEN`. His call to add a member to a workspace, the unit that separates projects in an organization, goes out with the token.